Three identifiers and two permissions make up the sample workflow for running Claude Code with federated credentials in GitHub Actions. The permissions are `id-token: write` and `contents: read`. The identifiers, filled with placeholder values, are a federation rule ID, an organization ID and a service account ID, supplied together with the prompt:

```yaml
with:
  prompt: "Your prompt here"
  anthropic_federation_rule_id: fdrl_xxxxxxxxxxxx
  anthropic_organization_id: 00000000-0000-0000-0000-000000000000
  anthropic_service_account_id: svac_xxxxxxxxxxxx
```

These inputs go to `anthropics/claude-code-base-action@beta` in the Workload Identity Federation example from the Claude Code Base Action's README.